An online chess-coaching service schedules lessons through an agent, and its Python backend learns where each student lives only after login. The developer needs the exact request that hands this detail to a session that is already underway.

In Claude Managed Agents (beta), on a model that supports it, that request is an event of type `system.message`, which adds system-level context to the session. Its `content` is a list of text items, not a bare string:

```python
client.beta.sessions.events.send(
    session.id,
    events=[
        {
            "type": "system.message",
            "content": [
                {
                    "type": "text",
                    "text": "The user's current timezone is America/New_York.",
                },
            ],
        },
    ],
)
```

The list must contain at least 1 and at most 1,000 text items, so an empty list falls outside the accepted range. C# and Go name the field `Content`. The server appends the text as a `role: "system"` turn.